A podcast network tried a beta on its internal show-notes generator on Claude Platform on AWS. Later a developer changed the workspace's data settings, expecting earlier prompts and outputs to vanish, and also wondered why the team couldn't browse them.

Both points follow from getting access to Enterprise Frontier Safeguards (EFS). After that, workspaces configured to retain data, whether in Anthropic-managed storage or in your own bucket, may keep copies of API requests and responses. Reconfiguring workspace or organization settings later doesn't remove copies that were already kept.

Reading a copy is possible in two cases only: the organization connects **Safety Case and Transcript storage**, or Anthropic flags the copy for the team's review. A team that wants to read its show-notes transcripts should connect that storage, and should review each workspace's retention configuration before accepting the EFS terms.